**Annotated Template: Writing Up a Claude API Cost-Optimization Pass**

Both deliverables of `/claude-api cost-optimize`, the cost profile and plan and the changes, can be drafted from an outline like this one. A lever is one cost-reducing measure.

```
DELIVERABLE 1: COST PROFILE AND PLAN
  Assumptions: scope, quality bar, baseline
  Token profile
  Levers chosen, each with its measured expectation
  Levers skipped, each with its reason

DELIVERABLE 2: CHANGES
  1. <free win>          [applied and measured]
  2. <free win>          [proposed]
  3. <effort or budget>  [needs an eval]
  4. <model choice>      [needs an eval]
```

**Notes on the plan.** The skipped levers are the ones left out on purpose, and they include any dropped for platform availability. Writing down the reasons saves the next engineer from reopening settled questions.

**Notes on numbering.** The numbers follow application order. Free wins, which cut cost with no loss of output quality, take the first numbers. Effort and budgets follow, and model choice is last. The tags in the outline are examples, and each real change receives whichever of the three describes it.

**Notes on what each entry reports.** An *applied and measured* entry is possible where the user approved the measurement runs. It shows expected versus measured cost per task and says whether the pass rate held or not. Where the runs were not approved, or where a tradeoff lever has no eval yet, the entry is left as a proposal. A proposal states its expected savings and the published quality cost.